One set of project parameters serves two kinds of report on Claude Platform. A team that has grouped usage by project can group cost the same way, because the Usage and Cost Analytics API accepts the project and project tag parameters at both of its report endpoints, the one for usage and the one for cost:

```
group_by[]=claude_project_id
```

This capability is in beta, under the header `analytics-usage-cost-2026-08-24`.